Tomasz, an IT director, is merging the systems of a newly acquired company. He hears that the legal department has a tool that follows post-closing work, and he asks whether it could run his migration plan as well.

It cannot. The integration-management skill in Anthropic's corporate-legal plugin states that it does not manage business integration workstreams, and it lists IT, HR, finance and real estate. Its subject is the legal workstream after a deal closes: consents, contract assignments, entity rationalization, IP recordals and purchase agreement obligations.

The skill does have a limited role in Tomasz's area. It tracks legal's touchpoints in the business workstreams and flags when legal input is needed. Ownership stays with the business function, so Tomasz keeps running the migration plan, and the legal team's tracker records only the points where that plan involves them.